Async tools in a Claude Managed Agents (beta) multiagent session determine when the client replies to a tool call. Each call is answered at its own event, and an idle event is not the cue. The replies are `user.tool_confirmation` for a call paused for approval and `user.custom_tool_result` for a custom tool call, including calls that subagents cross-post to the primary thread.